Lesson notes in a piano school's practice app come with audio clips and scanned sheet music. The developer packs all three into each retrieved item and writes the items into Claude's side of the conversation, as though Claude had found them itself.

Both choices break the rules for `search_result` blocks, the Claude API content type that lets Claude cite a developer's own material. A search result's `content` array holds text blocks only, with no images or other media. The block must also come from the user side, either directly in a user message or inside a tool result. An assistant message containing one is rejected.

The fix in the Messages API is to put only the written notes in each `search_result` and send it in a user message, where a scan can travel as a separate image block beside it. Managed Agents is narrower and accepts search results only in tool results.